By habit, an engineer at a drone-photography firm sketches a root, an intermediate beneath it, and a leaf certificate at the bottom for claude.ai's connection to the flight-log server.

The "Your own server certificate" option of a Claude Enterprise MCP tunnel asks for a flatter layout. The certificate for the stack's proxy comes directly from the root certificate authority (CA):

1. In your certificate system, create a self-signed root CA that meets all the tunnel's CA certificate requirements.
2. Save its certificate as `ca.crt`.
3. Directly from that CA, issue `tls.crt` and `tls.key`, meeting all the server certificate requirements.

Dedicate the CA to the tunnel, since anyone with a connect token who can get a certificate for your tunnel domain from it can impersonate your proxy. If a CA created for this option is already active on the tunnel, reuse its `ca.crt` rather than making another.